**Asking for many permissions in one grant**

Sixteen OAuth scope values and 512 characters are the most that one credential can request when a Claude Managed Agents agent accesses an MCP server as itself. Both limits apply at once, so a short list of very long values can exceed the character maximum. Any scope reserved by Anthropic is off limits. These constraints sit on `scope`, an optional field of the `wag` credential used for workload authorization grants (beta).